# Issue reference links in Claude Code

In a Claude Code interactive session, Claude's replies sometimes mention an issue in a repository's issue tracker. When such a mention is written as `owner/repo#123`, Claude Code turns it into an issue reference link: you click the text and the issue opens. This works as long as your terminal supports hyperlinks.

## The form of the reference

A linkable reference has two path parts, the owner and the repository name, followed by `#` and the issue number. Claude Code links only that two-part form. If Claude writes a bare `#123` with no owner and repository in front of it, the text stays plain and there is nothing to click.

## Where the host comes from

The text `owner/repo#123` names an owner, a repository and a number, but it contains no host name. Claude Code supplies the host by reading your git remote. It identifies the repository you are working in and builds the URL for that repository's host. The repository named inside the reference plays no part in choosing the host.

For a remote on github.com or on a GitHub Enterprise host, the URL follows this pattern:

```
https://<host>/owner/repo/issues/123
```

Suppose your remote points at github.com and Claude mentions `acme/widgets#57`. The link goes to:

```
https://github.com/acme/widgets/issues/57
```

With a remote on a GitHub Enterprise host named `github.example.com`, the identical reference leads to `https://github.example.com/acme/widgets/issues/57`. The owner, repository and number come from what Claude wrote, and the host comes from your own remote.